**I can clone our marketplace repo from my terminal with no trouble, yet Claude Desktop fails on the same machine. Isn't it the same git with the same config?**

Not the same config. When Claude Desktop on 3P clones a git plugin marketplace, the clone reads git's system-level configuration and ignores anything set with `git config --global`. If your terminal clone depends on a global setting, it succeeds there and fails in the app. Move the settings that the clone needs into the system-level file on each device.

Credentials are handled separately. For an entry whose `credentialKind` is `"userGit"`, meaning it uses the user's own git credential helper, the credential lookup reads both the system-level and the global configuration.